**Q: I'm building a little log viewer for my agent, and I'd love to show what happened when it left a worktree. Was it kept or thrown away, and was anything lost? Is that reported anywhere?**

Yes. The `ExitWorktree` tool in the Claude TypeScript Agent SDK returns the action taken and details about the git worktree that was exited:

```typescript
type ExitWorktreeOutput = {
  action: "keep" | "remove";
  originalCwd: string;
  worktreePath: string;
  worktreeBranch?: string;
  tmuxSessionName?: string;
  discardedFiles?: number;
  discardedCommits?: number;
  message: string;
};
```

`action` answers your first question with either `"keep"` or `"remove"`. It always comes with `originalCwd`, `worktreePath` and `message`. For the second question, look at the numbers `discardedFiles` and `discardedCommits`. Those two are optional, as are `worktreeBranch` and `tmuxSessionName`, so your viewer should tolerate their absence.